Responsibility for knowing which client household the data describes stays with the main Claude even after reads are fanned out to subagents. It checks that every returned block points to the same household before building the prep document. A subagent that meets several candidates or a mismatch halts and reports `IDENTITY MISMATCH`; Claude puts the candidates to the advisor, gets confirmation and sends the read again. For accounts the advisor has already confirmed, Claude skips the question and resends with that set, noting that titles need not match. Anthropic's Claude for Financial Advisors plugin specifies this in its `/pre-meeting` skill.